After a trial of an issue tracker ended, Tomás wanted its connection gone from his Mac. He had signed in to the tracker's MCP server from Claude Code, and he removed the server with `claude mcp remove` at a moment when his macOS keychain happened to be locked. He wondered whether the stored login had left along with the server.

Claude Code now reports that situation. Release 2.1.359, from January 5, 2027, added a warning for when `claude mcp remove` can't delete an MCP server's saved sign-in. A locked macOS keychain is one example of a cause. If Tomás sees the warning after running the command, he knows the saved sign-in was not deleted and still needs his attention. To confirm which release is on his machine, he can run:

```bash
claude --version
```